`base_url` and `http_client` are the two arguments that redirect a client of the Anthropic Python SDK. The first names the server that receives Claude API requests. The second takes a `DefaultHttpxClient`, whose `proxy` argument names the proxy. Both `Anthropic` and `DefaultHttpxClient` are imported from `anthropic`. Use `DefaultHttpxClient` here rather than a raw `httpx2.Client`, so that the default timeouts and connection limits survive.

```python
from anthropic import Anthropic, DefaultHttpxClient

client = Anthropic(
    base_url="http://my.test.server.example.com:8083",
    http_client=DefaultHttpxClient(proxy="http://my.test.proxy.example.com"),
)
```